# How the Rust MCP client knows Claude has finished answering

A chatbot connected to an MCP (Model Context Protocol) server has to tell a final answer apart from a request to run a tool. The Rust client from the "Build an MCP client" tutorial (2026-07-28 docs version) decides by sorting each reply's content blocks by type:

```rust
match block_type(block) {
    "text" => {
        if let Some(text) = block.get("text").and_then(Value::as_str) {
            final_text.push(text.to_string());
        }
    }
    "tool_use" => tool_uses.push(block.clone()),
    _ => {}
}
```

An empty `tool_uses` list means the loop ends and the accumulated text becomes the answer. This logic lives in `process_query`, which begins by sending the user's question and the server's tools to Claude.